Fatima, an HR generalist, described her onboarding checklist to Claude so that it could follow the same routine in later chats. Curious, she wants to find where her explanation ended up and how to read it.

She created a Claude skill, and her process lives in its `SKILL.md` file. Every skill needs this file, since it is the instruction file that explains the process. It has two parts. At the top are the skill's name and a statement of what it does. Below that come clear instructions on how to do the task, in her case the onboarding steps. Fatima did not have to format any of it: when a skill is created through conversation, the person describes the process and Claude structures it into proper instructions.